**`ExitWorktree`**

The `ExitWorktree` tool in Claude Code changed in version 2.1.327: it now asks before removing a worktree that may hold unsaved work. In don't-ask mode, or when nobody is there to answer, the removal is refused. Three things can still allow it in those cases: an allow rule, auto mode, or bypass permissions mode.

```
ExitWorktree
```